# Pre-flight checklist: the last clicks before a workspace is bound to your key

Use this list on Claude Platform when a Google Cloud KMS key has been added in the Claude Console as a customer-managed encryption key (CMEK) and you are about to attach it to a workspace. The attachment is permanent, so settle each item first.

**Before you attach**

- [ ] The **Encryption keys** section is visible on the Data retention page. When it is absent, pick **Organization** in the dropdown menu at the top.
- [ ] You clicked **Verify** next to the key in that list and got **Connected**. A result of **Connection failed** means that the check did not pass, so troubleshoot it.
- [ ] Everyone involved knows that the key can be neither removed from the workspace nor replaced with a different key afterward.
- [ ] Whoever administers the key in Google Cloud knows that deleting it leaves Anthropic unable to recover the data it protects.

**While you attach**

- [ ] The dropdown menu at the top of the Data retention page now shows the intended workspace.
- [ ] The intended key is selected under **Encryption key**, and you clicked **Save**.
- [ ] You ticked the checkbox stating that you have read the CMEK documentation, then clicked **Confirm**.

**After you attach**

- [ ] The Console displayed **Workspace settings updated.**
- [ ] Your cloud provider's audit log shows Anthropic's calls to the key. These entries appear once the key takes effect. In Google Cloud they depend on Cloud KMS Data Access audit logs (Data Read and Data Write), which are off by default.